The request body of Update External Key, a beta Claude API endpoint that partially updates an organization's CMEK config, accepts three parameters: `display_name`, `geo` and `provider_config`. Each one is optional and each one may be null. Parameters omitted from the body are left unchanged. `display_name` can always be edited, while `geo` and `provider_config` cannot be changed once a workspace references the config.